An engineering manager kept seeing her team rebuild nearly the same integration for each new partner and wondered whether other firms lost time the same way. The trading firm Optiver did. Each exchange connection at Optiver needs a session-management component, the software for login, heartbeats, message sequencing and error recovery. Before coding agents, building one took about four weeks, spent on reading the protocol, building, testing, expert review and exchange certification. In Anthropic's case study on Optiver, David Gross, Head of Options Technology at Optiver, described why prior experience did not remove the effort: "Most of it felt like work we'd done before, but never quite identically, so the repetition never fully collapsed into reuse." Exchanges each have their own version of the protocols that carry orders and prices.